The Dazzer plugin in the Claude plugin marketplace includes one connection, itself named Dazzer, which connects to graph.dazzer.io. The plugin provides a memory that a person and their team's AI tools read from and save to, and the user signs in with a Dazzer account. The connection is listed alongside seven skills that hold Dazzer's rules for using the memory.